**Q: Will my current advisor setup carry over when the main model becomes Claude Sonnet 5.6? I'm on Claude Haiku 4.5 and have a debug panel that prints the advice.**

A: Not necessarily. Claude Sonnet 5.6 can reject an advisor, and if it rejects yours, you need to replace that advisor. You should also expect the advice to be encrypted on Claude Sonnet 5.6, so review the debug panel and any other code that assumes the advice arrives as readable text.

This migration step covers Messages API code coming from Claude Haiku 4.5, Haiku 5.5, and Claude Sonnet 5.5, 5 and 4.6. It isn't among the steps for Claude Sonnet 4.5 or Claude Sonnet 4.